**I'm new to this. When I call the Compliance API to delete a Claude project, how do I tell it which project I mean? Do I pass the project's name?**

You identify the project by its ID, and the ID goes in the URL. The Delete project endpoint of Anthropic's Compliance API has a single path parameter, `project_id`, which is a string. Use the value exactly as the list endpoint returns it. An ID looks like `claude_proj_abc123`, so a request for that project would target:

```
DELETE /v1/compliance/apps/projects/claude_proj_abc123
```

Double-check the ID before sending, since the call is a hard delete of the project and its associated data. It also requires that the project have no attached chats and returns a 409 otherwise.